`export_format` is a required field on the Claude Compliance API activity `claude_artifact_exported`, and it states the format of the export. It has twelve listed values: `csv`, `docx`, `html`, `image`, `markdown`, `pdf`, `pptx`, `text`, `video`, `xlsx`, `zip` and `unspecified`. The value `unspecified` stands for any other format. Values may be added over time. An excerpt for a PDF export, with other fields left out:

```json
{
  "type": "claude_artifact_exported",
  "export_format": "pdf"
}
```